Who can confirm whether Claude Opus 5.6 is usable under Zero Data Retention (ZDR) on Claude Platform on AWS? The organization's Anthropic account representative can. An organization that doesn't qualify should leave its ZDR-dependent workloads on a model with no 30-day retention requirement, or it can look into the other ways to use such a model. Models with this requirement are called Covered Models.